**What happens to plugins that aren't named**

A `"by_plugin"` marketplace entry in Claude Desktop on 3P (20.3155.0 or later) doesn't have to list every plugin. With no catch-all, the remaining plugins are left for users to install, except where `marketplace.json` on a trusted origin gives them a different level. An administrator who wants one explicit level for all the leftovers adds the catch-all key, `"*"`, to `plugins`:

```json
"plugins": { "expense-policy": "auto_install", "*": "available" }
```